When security is critical and Anthropic's managed programmatic tool calling doesn't fit a project's requirements, a team can host a sandboxed container for the code that Claude writes to call tools. The team gains safety and complete control of the execution environment. It also takes on a system that is complex to build and keep running, with infrastructure and inter-process communication both to manage. The name for this option is self-managed sandboxed execution.